Where do training examples come from? A developer for a craft beer distributor has decided to teach Claude the company's way of summarizing supplier agreements, and his first idea is to grab a random pile of contracts from the archive.

Fine-tuning, which retrains Claude on a custom dataset and is currently offered only through Amazon Bedrock, starts somewhere else: with identifying errors. He should collect the instances where Claude's summaries were inadequate. Three kinds of failure are worth watching for:

- A critical legal detail is missing, such as a termination clause that never made it into the summary.
- The context was misunderstood.
- The legal terminology was inappropriate.

Once he has identified these issues, he compiles the problematic examples into a dataset. That dataset includes each original agreement alongside a corrected summary, and the model is then retrained on it.